**A "depth" slider that now returns errors**

Users of a chess-coaching app drag a slider to choose how hard Claude should ponder a position. Behind it, zero sends `thinking: {"type": "disabled"}`, and higher positions send `thinking: {"type": "enabled"}` with a growing `budget_tokens`. On Claude Fable 5.2, every slider position produces a 400 error.

Neither setting works on this model, because adaptive thinking is always on for Claude Fable 5.2. It can't be turned off or given a fixed token budget. A valid request leaves `thinking` out or sends this:

```json
{
  "model": "claude-fable-5-2",
  "thinking": {"type": "adaptive"}
}
```

Thinking depth is controlled with the effort parameter instead. The slider can map onto the five effort levels that Claude Fable 5.2 supports: `low`, `medium`, `high`, `xhigh`, and `max`. The API default is `high`.